**Comparison: who is told about what in the clinical-trial-protocol template**

Sections 8.3.6 to 8.3.9 of the protocol template in Anthropic's clinical-trial-protocol skill direct safety information to different audiences. In the table, IRB stands for Institutional Review Board.

| Section | Subject | Recipients |
|---|---|---|
| 8.3.6, device example (investigator) | Unanticipated Adverse Device Effect Form | Study sponsor and reviewing IRB |
| 8.3.6, device example (sponsor) | Results of evaluating that effect | FDA, all reviewing IRBs, participating investigators |
| 8.3.7 | Adverse events, serious adverse events, study-related results | Participants |
| 8.3.8 | Events of special interest | Sponsor, study leadership, IRB, regulatory agencies |
| 8.3.9 | Pregnancy | Data Coordinating Center or NIH, IND or IDE sponsor, study leadership, IRB, regulatory agencies |

The two device reports carry deadlines. The investigator files as soon as possible and no later than 10 working days after first learning of the effect. The sponsor reports within 10 working days after first receiving notice, then supplies any additional reports the FDA requests.

The other three are completed if applicable and otherwise noted as not applicable. Under 8.3.7, participants may be informed individually or in aggregate, and the protocol also plans for detecting and managing incidental findings from study procedures. Section 8.3.8 takes in events such as secondary malignancies in oncology trials, along with reportable events not included earlier: cardiovascular and death events, medical device incidents including malfunctions, laboratory test abnormalities and study intervention overdose. Section 8.3.9 asks for the pregnancy policy and procedure and for procedural modifications, such as stopping the study intervention while safety follow-up continues and asking permission to follow pregnant women to pregnancy outcome.